`verifySignature(req)` checks Zoom webhook signatures in the Zoom plugin's REST + webhooks chaining example. It builds the message `v0:{x-zm-request-timestamp}:{raw body}`, computes an HMAC-SHA256 hex digest keyed with `ZOOM_WEBHOOK_SECRET`, adds the prefix `v0=`, and compares the result with the `x-zm-signature` header. When they differ, the webhook route replies 401 `invalid_signature`.

```js
function verifySignature(req) {
  const ts = req.headers['x-zm-request-timestamp'];
  const sig = req.headers['x-zm-signature'];
  const msg = `v0:${ts}:${req.rawBody || ''}`;
  const expected = `v0=${crypto.createHmac('sha256', process.env.ZOOM_WEBHOOK_SECRET).update(msg).digest('hex')}`;
  return sig === expected;
}
```